**Decision guide: which reply does an inbound lead get?**

This guide follows `response_patterns.md`, a reference file of the speed-to-lead skill in Anthropic's Small Business plugin (GitHub repository anthropics/knowledge-work-plugins). The file assigns a reply structure to each of four lead buckets, Qualified, Hot, Unclear and Out of scope, and also sets a digest format for scheduled runs.

**Before choosing: has a person already answered?** Claude is told to check the thread first and never reply under a human's response.

**The lead is Qualified.** Use the standard reply, which answers the question, confirms the business can help and offers real calendar slots.

**The lead is Hot.** The reply structure is identical to the Qualified one. Two things change: a human is told immediately, and the ask gets more direct. The routing message that alerts the owner closes on a single instruction, such as calling the lead now. It does not close on a summary or a set of options.

**The lead is Unclear.** Ask one question, the one that settles which bucket the lead belongs in. A four-question form loses the lead, according to the skill.

**The lead is Out of scope.** Say honestly that the business does not do this work, and refer the prospect to someone who does. The skill reasons that in a small market the referral comes back, and that the alternative is a review complaining nobody answered. When there is nobody to refer to, Claude should still reply. The file's sample line is "Not something we do, sorry — didn't want to leave you hanging", which it says beats silence.

**Whatever the bucket, size the reply to the inquiry.** The skill calls this matching the prospect's register: a three-word inquiry gets a short reply, and a detailed one gets a fuller answer.